Protected health information posted in a public channel where Claude is on may have been saved into workspace notes, which Claude Tag (Anthropic's Claude app for Slack) stores with the workspace and reads in every channel. Deleting such a note takes effect immediately across all channels. An Owner should therefore check the workspace's memory, in addition to removing the channel's scope, and delete any note holding the information. The notes are found on the **Channels** tab: open the workspace's page, then its **⋯** menu, then **View memory files**.